**`cargo add anthropic`**

`cargo add anthropic` is the installation command for the Anthropic SDK for Rust, the public beta library that lets Rust applications use the Claude API. It uses Cargo, Rust's package manager, to add the `anthropic` crate to a project:

```sh
cargo add anthropic
```

The SDK needs Rust 1.94.1 or later, a C compiler for its default TLS library, and a tokio runtime for its default HTTP client.